**Q: Do I have to tell Claude "use the PowerPoint skill" each time I want slides? I assumed skills only run when you call them by name.**

No, Anthropic's built-in skills don't need to be invoked explicitly. With Code execution and file creation turned on, Claude decides from your request when a skill is needed and uses it automatically. If you ask it to "Create a PowerPoint presentation about Q3 results," it applies the PowerPoint skill, provided the capability is enabled.

The built-in skills are available to all Claude users. They include enhanced Excel spreadsheet creation and manipulation, professional Word document creation, PowerPoint presentation generation, and PDF creation and processing.